At a regional bus operator, the person who reviews the company's Claude Enterprise setup has no administrator Console access. She emails an admin a checklist and waits days for typed answers. A developer, Oren, wants to replace those emails with a script.

The Compliance API's Get effective organization settings endpoint suits this job. It returns the settings in force for one organization linked under the parent organization, and the reviewer needs no administrator Console access. She can compare retention windows, content redaction, single sign-on enforcement, the IP allowlist and session-duration controls with the documented baseline.

Oren's script calls `GET /v1/compliance/organizations/{org_uuid}/settings` with a Compliance Access Key that has the `read:compliance_org_data` scope. The target must be a linked organization, because the parent itself isn't valid. Anthropic enables this endpoint per parent organization, separately from the rest of the Compliance API.